Enterprise allowlist changes can take days, which makes one Claude Tag setup task worth starting right away. Claude Tag, Claude in a team's Slack channels, needs each connected service to be reachable from the internet. When one of those services accepts traffic only from approved source IP addresses, its allowlist needs an entry for Anthropic's published egress range.